Claude Cowork is the Anthropic product for handing off work to Claude. The pattern has three steps: a person briefs Claude on a task, steps away, and comes back to the results. Handing the work off does not mean losing control of it, because the work can be steered from anywhere. Claude Academy includes learning material on Claude Cowork.